**Made an artifact in Claude Cowork in September 2026. Is it a live artifact?**

Normally, no. "Live artifact" refers to artifacts created in Claude Cowork before August 19, 2026, which still open and share but can't be edited in place. Anything made in Cowork on August 19, 2026 or later works like any other Claude artifact, so your September one follows the ordinary rules for creating, working with and sharing artifacts. There is an exception at the organization level: organizations that use customer-managed encryption keys (CMEK), zero data retention (ZDR), or a HIPAA-ready configuration keep using live artifacts.